**Works in Claude Code, fails in Word**

Hannah tested her contract-library MCP server in Claude Code and Claude Desktop, and both ran without errors. Her firm then listed it as a connector for Claude for Word through an LLM gateway, and it fails there although the server hasn't changed.

Missing CORS headers are the thing to check. CORS headers tell a browser which origins may read a response. In the Claude for M365 add-ins on third-party platforms, every request to a connector comes from `https://pivot.claude.ai`, so the browser discards any response that lacks them. Claude Desktop and Claude Code don't enforce CORS, so success there doesn't show that the add-in will work.

This command tests the preflight only; `POST` responses need their own CORS headers:

```bash
curl -si -X OPTIONS https://mcp.example.com/mcp -H "Origin: https://pivot.claude.ai" -H "Access-Control-Request-Method: POST" -H "Access-Control-Request-Headers: content-type,mcp-protocol-version"
```